**Q: Honest question: why is `content` a list in Bedrock messages to Claude? It feels overbuilt when all I'm sending is one sentence.**

The structure can look overly complex at first, but a single message on Amazon Bedrock can contain different types of content: text, images or other media types. Making `content` a list is what allows multimodal requests, meaning requests that combine more than one kind of input.

A one-sentence prompt in Python has a list with one item:

```python
user_message = {
    "role": "user",
    "content": [
        {"text": "What's 1+1?"}
    ]
}
```

A multimodal user message puts several items in that same list. For example, it can hold an image block in png format with source bytes, followed by the text "What's in this image?".